**`workspace_id` and `service_account_id` path parameters**

`workspace_id` and `service_account_id` are the two path parameters of the Claude API's Update Service Account Workspace Member endpoint, which changes a service account's role in a workspace. Both are strings. `workspace_id` is the ID of the workspace, and `service_account_id` is the ID of the service account. They appear in the URL in that order:

```
POST /v1/organizations/workspaces/{workspace_id}/service_accounts/{service_account_id}
```